The Claude Security plugin, which scans codebases for vulnerabilities in Claude Code, has a version to check when something fails: if one of its commands or options doesn't work, confirm that you have version 0.13.1 or later. Claude Code updates the plugin automatically unless auto-update is turned off, and you can also update it yourself.